A bike-rental kiosk backend switches its model ID to `claude-fable-5-1`, and every booking request comes back with a 400 error. The code had been making Claude call one named booking tool each time, mainly so that dates and bike sizes would arrive in a predictable structure.

The cause is `tool_choice`, the request setting that governs whether Claude calls a tool. At the September 1, 2026 launch of Claude Fable 5.1 and Claude Mythos 5.1, `tool_choice` types `any` and `tool` weren't supported and returned a 400 error on both models. Types `auto` and `none` kept working as before.

The developer changes the type from `tool` to `auto`, which clears the error. The real goal was well-formed booking data, and on these models strict tool use or structured outputs is the way to guarantee schema-conformant tool inputs.